**Q: What separates `[verify]` from `[verify-pinpoint]` in a launch review memo from the product-legal plugin?**

Both are tags for citations drawn from model knowledge under the launch-review skill in Anthropic's claude-for-legal repository. `[verify]` covers citations that are real but should be checked: specific implementing regulations, agency guidance, enforcement actions, case holdings, thresholds, effective dates and post-2023 amendments. `[verify-pinpoint]` covers pinpoint citations, meaning specific subsection letters, volume/page numbers and paragraph numbers. According to the skill, pinpoint citations carry the highest fabrication risk, and they should always be verified against a primary source.